Receiving and processing live Zoom audio, video, screen share, chat, and transcript data is work for the developer's backend, and the Zoom service that feeds it does not by itself act as a frontend UI SDK. The partner-built Zoom plugin's `zoom-rtms` skill describes that service as primarily a "backend media ingestion service". Its name is Realtime Media Streams, shortened to RTMS.